**Replacing LFS placeholders with real plugin files**

To get a marketplace plugin's complete files onto Claude Desktop on 3P devices when the repository stored them in Git Large File Storage (LFS), the repository's owner needs a clone that holds the full files. Removing the `filter=lfs` lines from `.gitattributes` isn't enough by itself, because the placeholders remain in the repository unless the owner also runs this command in that clone before committing:

```bash
git add --renormalize .
```

After the push, every pinned commit has to be updated, and that includes the `sha` given for the plugin in `marketplace.json`.